An equity researcher notices that a company's announcement and the public trial registry give different enrollment counts for the same study. She is tempted to pick one quietly.

Anthropic's asset-comps writing style guide, in the anthropics/life-sciences repository, tells Claude to cite both when they disagree and to explain which figure is used. Its sample case reads:

```markdown
The press release reports [200 patients](source1), while ClinicalTrials.gov shows [180 enrolled](source2).
The registry figure of 180 is used.
```

Both numbers stay visible with their links, and the choice is stated. For deciding which document ranks higher, the guide defers to the source priority in `00-research-standards.md`, so that research and writing resolve conflicts the same way.